What should each tested configuration report back, and what happens when one of them solves nothing? A data engineer building a model comparison for invoice extraction runs into both questions. The example `run_cell` wrapper in sweep.md, part of the eval-audit-and-sweep skill in Anthropic's anthropics/cwc-workshops repository, returns five metrics for each cell (one model-and-parameter combination): `pass_rate`, `cost_per_task`, `cost_per_success`, `secs_per_success` and `p50_latency`. Here `n` is the number of examples, `passes` the judge's pass count, `cost` the total spend, `secs` the total time and `lats` the per-example durations.

```python
    return {
        "pass_rate": passes / n,
        "cost_per_task": cost / n,
        "cost_per_success": cost / passes if passes else float("inf"),
        "secs_per_success": secs / passes if passes else float("inf"),
        "p50_latency": sorted(lats)[n // 2],
    }
```

With zero passes, both per-success figures become `float("inf")`. The skill says these two usually matter most, because they fold quality and efficiency into one number.